Before approving a new integration, Farid, an IT manager at an insurance brokerage, wants to see the concrete actions an assistant could take on individual hiring records in Greenhouse.

The Claude marketplace listing for the official Greenhouse MCP server names tools, which are the actions Claude can call. Among those that act on a single record are:

```
activate_user
add_candidate_note
anonymize_candidate
convert_prospect_to_candidate
create_application
create_applied_candidate_tag
create_approval_flow
create_attachment
create_blocked_spam_source
```

These are part of the more than 150 tools that the listing says the server offers. The names show Farid that the connector changes data as well as reading it, touching users, candidates, applications, tags, approval flows, attachments and blocked spam sources. Recruiters reach these tools by asking Claude in plain language.